**Custom tool call on the Bedrock stream, no `evaluated_permission` field. Safe to treat as allowed?**

No. In Managed Agents on Amazon Bedrock (beta Claude API), a custom tool use event (`BetaManagedAgentsAgentCustomToolUseEvent`, emitted when the agent calls a custom tool) without `evaluated_permission` shows no decision, and the server may have refused the call.

Hold the call and watch the session stream. Run the tool only once a `session.status_idle` event lists the call's id in `stop_reason.event_ids`. An idle event that doesn't list that id is not enough. The wait can be long, and the listing may never come, in which case the tool should not run. The server can also close the call first, for example at an interrupt, and then you send nothing more for that id.